`BucketName`, on a CloudFormation stack's **Outputs** tab, decides the next step after you changed `RoleDigest` in the deploy command for Enterprise Frontier Safeguards (beta) customer-owned storage on Amazon S3 and **Test setup** could not assume the verify role. It matters when the successfully deployed stack is older than your first deploy for this bucket. If it shows another bucket, leave the stack alone and run the **Connect storage** dialog's command for this bucket. If it shows this bucket, your deploy changed another bucket's stack: run nothing more and contact your Anthropic account team at once.